**Why a notebook cell shows `[*]` during an Excel request**

A Jupyter cell that sits at `[*]` for a minute or two after asking Claude for a spreadsheet is most likely still working, since that marker means the cell is running. It should be left alone until it finishes. The October 14, 2025 Claude Cookbook Skills tutorial (beta Skills feature, `claude-sonnet-4-6` by default) reported 1-2 minutes as the typical wait for a workbook with charts and formatting, and warned that highly complex documents can exceed the usual times. That figure applies to files built with Anthropic's `xlsx` skill.